**"Recovering from a rejected fallback credit retry" in brief**

"Recovering from a rejected fallback credit retry" is the Claude Platform example for the case where the Claude API rejects a fallback credit token on a retry. Such a rejection is possible, so retry code needs a plan for it. The documented recovery is to step down, which means moving through simpler retries after the token is rejected. One constraint applies along the way: the retries must be arranged so that server tools do not run twice.